"Who turned this off?" a product designer asks Grace after finding a Slack tool grayed out in Claude. Grace handles roles for their Claude Enterprise organization and asks him to read the message aloud, hoping it will name the cause. It says only "This tool is not enabled for your role. Contact your administrator."

The wording won't settle it. Members can't tell which layer restricted a connector tool, because the message is the same whether the limit comes from the organization-wide tool policy, a role grant, or both.

Grace has to compare the two herself. She looks up the tool's policy under Organization settings > Connectors, then checks the Connectors tab of each custom role that the designer, whose role is "Custom," gets through his groups. The stricter of the policy and his most permissive role grant is what he experiences.